What a Model Context Protocol (MCP) transport binding guarantees about delivery and ordering, how it handles errors, and how reconnection and resumption behave are reliability questions. Multiplexing, load distribution, resource efficiency and transport-level connection management sit alongside them. All of these topics are grouped under the heading Scalability and Reliability, which is in scope for the MCP Transports Working Group.